**An advisory lands on Friday afternoon**

Mei is on call for security at a retail chain when she reads that a popular AI tool connector, used by many of the company's developers, has a vulnerability. Her first idea is to post "please update" in the team chat.

The connector is a local Model Context Protocol (MCP) server. When a widely used local server, or the SDK inside it, turns out to be vulnerable, an organization needs to do four things:

1. Find every instance through the inventory of MCP client configuration files.
2. Block the server's egress (outbound network traffic) at the proxy or firewall while responding.
3. Rotate every credential that those client configs passed to it.
4. Push the fixed, pinned version through the approved channel.

MCP cannot patch or contain processes on machines it does not manage, so Mei relies on the company's own endpoint and network tooling for these steps.